**Finding out where a displayed Server Card came from**

Was this card fetched over HTTPS, and when? Did a redirect send the request through other origins? What `ETag` came back? For a Streamable HTTP or SSE connection, the MCP Inspector web client (since 2.21.0) answers these questions about a server's Server Card, its published JSON description, in one place. That place also tells you which lookup supplied the card: the source recorded at import, or the reserved path `<server URL>/server-card`. All of it is on the **Source** line, inside the **Server Card** section of **Connection Info**.